**Can I postpone exporting until someone asks for the data?**

*Plan: build nothing now, query the Claude Compliance API whenever a request arrives, and export at that point. Any catch?*

Querying on demand is the recommended default. Rely on direct API retrieval and skip the parallel copy unless some data has to outlast its retention period or survive deletion.

The catch concerns those exceptions. The Compliance API cannot return content that retention has already removed, and it cannot return content that has been deleted. An export started when the request arrives may therefore come too late. Decide now which data must live longer than its retention period or beyond a deletion, and archive that data while it is still retrievable. Everything else can stay on direct retrieval.